A housing clinic supervisor whose students represent tenants wants a starting list of the time periods she must check. The Illinois placeholder file in the Claude for Law School Clinics plugin, `legal-clinic/references/plausibility-bands/IL.md`, offers four housing hints, all unconfirmed and left for her to verify. For nonpayment of rent it suggests a 5-day notice under 735 ILCS 5/9-209, described as a cure period to confirm against the statute. For breach of lease it suggests a 10-day notice under 735 ILCS 5/9-210. The eviction (forcible entry and detainer) response window is described as short, "often days not weeks", citing 735 ILCS 5/9-106.1 and local rule. Security-deposit return is hinted at 45 days after termination under Chicago RLTO § 5-12-080, which is city-specific. Each hint sits inside a `[FILL IN]` placeholder until she replaces it.